The logs of a bug-fixing agent for a mobile game studio show an odd rhythm. Told to "fix the failing save-file test," the agent opens the test, waits for the result, opens the loader, waits again, and then opens the config, although none of those reads needed the others.

This is a known behavior of Claude Fable 5.1 on the Claude API. It usually makes tool calls in parallel when a request names the items to fetch. In coding and computer-use loops, such as custom coding agents, bash-and-editor harnesses and computer use, the next independent calls are often implied by the task and never listed. There Claude Fable 5.1 might issue them one per turn.

The fix is one sentence placed at the end of the current request:

```text
First privately list what you need next; then request every item that doesn't depend on another's result in this one response.
```